In the Compliance API's Activity Feed, `claude_project_tags_updated` marks a change to the tags on a claude.ai project. It fills a gap, because editing a tag might not move the project's `updated_at`. The activity is sparse: it lists the IDs of the tag keys that changed and never includes a key's text or a tag's value. To turn an ID into key text, get the tag key by its ID with an Enterprise Admin API key that has the `read:project_tags` scope.